**Architecture decision record: permission policies for an issue-triage agent on Claude Managed Agents**

**Context.** Members of the public describe bugs in a web form. Our application relays each description in a `user.message` event. The agent has an MCP server for GitHub and one custom tool, which our application executes. The proposal was to use `auto`, the policy under which the server evaluates each call, by pairing these two entries, where `mcp_server_name` matches the server's `name` in `mcp_servers`:

```json
{ "type": "url", "name": "github", "url": "https://mcp.example.com/github" }
{ "type": "mcp_toolset", "mcp_server_name": "github", "default_config": { "permission_policy": { "type": "auto" } } }
```

**Forces.**

- With `auto` on that toolset, calls to the third-party service can run unreviewed. A safe call to an MCP or built-in tool executes as under `always_allow` and never reaches us for approval. A safe custom tool call does reach us, marked `allow`.
- Relayed form text is read as our intent, as it would be in a `user.define_outcome` description. Intent can lead the server to allow a call it would otherwise deny. Some calls are evaluated as high-risk regardless, but that covers only some calls.
- MCP responses, tool results, fetched webpages and messages between session threads are not intent, and the server assesses them rather than obeying them. Their text can nonetheless sway a decision toward allowing a call.

**Decision.** The GitHub toolset stays at `always_ask`, its default. Every other tool that an anonymous submitter should not run without review is set to `always_ask` as well.

**Consequences.** GitHub calls wait for our `user.tool_confirmation` event. Tools that we would let a submitter run without review may use `auto`.